One action in Claude Managed Agents can produce webhooks about resources other than the one you changed. Delete a vault, and every credential inside it gets its own notification in addition to the vault's: `vault.deleted` plus one `vault_credential.deleted` per credential. Archive a vault, and the credentials' archival is reported as `vault_credential.archived`. Archive or delete an agent, and the resulting archival of a scheduled deployment shows up as `deployment.archived`. An endpoint receives these knock-on events only for the types it is subscribed to.